A solar-panel installer wants its quote-drafting agent to live on Claude Managed Agents on Amazon Bedrock, described as code next to the rest of its AWS setup. The developer's only template is a provider block written for the Claude API.

The Anthropic Terraform provider, which is in beta, needs a different block for Bedrock. It sets `platform`, `aws_region` and `aws_account_id`, and `organization_id` is left out:

```hcl
provider "anthropic" {
  platform       = "bedrock"
  aws_region     = var.aws_region
  aws_account_id = var.aws_account_id
}
```

Two rules apply to the rest of the configuration. It may use only the provider's Amazon Bedrock types, and each agent's model is an inference profile ID, for example `us.anthropic.claude-sonnet-5-5`. When it is time to run Terraform, `AWS_BEARER_TOKEN_BEDROCK` must be unset, or the provider stops, and the identity must be an IAM role, not an IAM user.